Before shipping a new server certificate for the connection between Claude and an engineering wiki, a developer at a robotics startup usually just reads the issuer name by eye. He wants a real test that the certificate is trusted by his signing authority.

For an MCP tunnel in Claude Enterprise that uses your own certificates, the trust check runs with OpenSSL 3 in the directory holding `ca.crt`, the certificate authority (CA) certificate, and `tls.crt`, the server certificate:

```bash
openssl verify -CAfile ca.crt -no-CApath -no-CAstore -x509_strict -purpose sslserver \
  -auth_level 2 -verify_hostname docs.abc123.tunnel.anthropic.com tls.crt
```

He replaces `docs.abc123.tunnel.anthropic.com` with the hostname of one of his tunnel routes. The command must print `tls.crt: OK`.

This test compares only local files, so an Owner should first confirm the CA is active on the tunnel, unless it was added earlier in the same task. Hostname and key checks must pass too.